Permanent, yet not required: that describes one choice in the Enterprise Frontier Safeguards (EFS) beta on Claude Platform. An Organization Admin carries it out in the Claude Console, after which it can never be reversed. Some features turn off as a result. Access Transparency, a record of Anthropic personnel access to covered data, can also come on for good. The choice is whether to attach a customer-managed key.